Users of a knitting-pattern converter can now attach scanned charts, but storing the scans fails even though ordinary Claude requests from the same role succeed.

The role carries `AnthropicInferenceAccess`, an AWS managed IAM policy for Claude Platform on AWS. Beyond the `Get*` and `List*` read wildcards and `CallWithBearerToken` (API key authentication), it allows five actions: `CreateInference`, `CountTokens`, `CreateBatchInference`, `CancelBatchInference` and `DeleteBatchInference`. Creating or deleting files is outside that list. So are changes to workspaces and the management of skills, user profiles, encryption keys and telemetry destinations.

Uploading through `POST /v1/files` needs `CreateFile`, which an extra custom statement can supply:

```json
{
  "Effect": "Allow",
  "Action": "aws-external-anthropic:CreateFile",
  "Resource": "arn:aws:aws-external-anthropic:us-west-2:123456789012:workspace/wrkspc_01AbCdEf23GhIj"
}
```

Removing old scans would also require `DeleteFile`.